A banner on a Cowork task stating that it runs only on your computer tells you the task won't transfer if you move your personal Claude account into a Team or Enterprise organization. The task and your connected folders stay where they are locally, and you should copy whatever you need from them. Work done in Claude Code's cloud, covering web, mobile, and scheduled-task sessions, likewise doesn't come along; these Claude Code cloud sessions aren't migrated.